`skills/rest-api/references/tasks.md` is the Zoom Tasks API reference in the partner-built Zoom plugin, a Claude plugin for planning, building and debugging Zoom integrations kept in Anthropic's knowledge-work-plugins GitHub repository. The file calls itself the "Authoritative endpoint inventory for Tasks." It mirrors the official Zoom API Hub OpenAPI document for the Tasks product area, and the HTTP methods and paths it lists are generated from the `paths` object of that document.